**Q: Which of our existing systems can Claude for Nonprofits hook into?**

Claude for Nonprofits connects Claude to Salesforce, to an organization's productivity suite, and to nonprofit-specific plugins. Anthropic names Blackbaud, Benevity and Candid as examples of those plugins. The point of the connections is that a team can work across the tools it already uses in one place. For productivity suites, Anthropic offers Claude for Microsoft 365, which works in Excel, Word and PowerPoint, and Claude for Google Workspace, which brings Claude into Docs, Sheets and Slides. Nonprofit plugins are included in the Team plan, and the Enterprise plan includes everything in Team.